Your own server certificate, on a Claude Enterprise MCP tunnel where you supply one, has to meet the tunnel's certificate requirements. If it misses one, Anthropic rejects the proxy's certificate, and the proxy's log shows `tls handshake failed` for each request. Check the server certificate, then renew it with a certificate that passes. This is one of four causes to rule out; the others are an inactive certificate authority, an underscore in the route name, and an expired server certificate.